**I prefer keeping notification logic in my codebase. Am I right that the Novu plugin in the Claude marketplace has skills for code-defined workflows, not just Dashboard work?**

You are right. Alongside its skill for authoring Dashboard step content, the Novu plugin includes skills for defining notification workflows in code with the `@novu/framework` package. The plugin, listed at claude.com/marketplace/plugins/novu, is a set of skills for building multi-channel notifications with Novu, and code-defined workflows are one of the tasks it names. It also has a skill for a separate job: connecting a Novu managed agent to a channel. So a developer working in code can turn to the same Novu plugin both for writing workflows with `@novu/framework` and for hooking a Novu managed agent up to a channel.